The error handler in a public library's reading-recommendation bot looks for the words "supports per-turn effort" to detect an unsuitable model. Running Claude Opus 5 on Amazon Bedrock, the bot lowers effort mid-conversation, gets a 400, and the handler never fires.

Amazon Bedrock words this failure differently. A per-message effort change (the beta feature that sets `output_config.effort` on an empty `system` message) returns `Extra inputs are not permitted` there, both for Claude Opus 5 and for models without the feature, such as Claude Fable 5. The message `output_config.effort requires a model that supports per-turn effort; this model does not` isn't used in those cases.

A missing `mid-conversation-output-config-2026-07-01` beta header yields similar wording, so the model and the beta value both need checking. Claude Opus 5.5 is supported on Amazon Bedrock and on `bedrock-runtime`.